**Giving Cloud Storage grants time to take effect**

Grants need time to take effect once a customer has run the setup for their Google Cloud Storage bucket. When the customer's confirmation arrives, hold off on the next step for 10 minutes. That next step is activation of the bucket if you work through the Admin API, or the **Test setup** button if you work in the Claude Console. The pause is part of connecting a customer's Cloud Storage bucket for Enterprise Frontier Safeguards (EFS) on Claude Platform.